An office coordinator wants to see meetings three ways: as a week grid, as a list of what is coming up, and as a timeline. Her developer, Tomás, has been keeping three copies of the event data in their version of the email agent demo from anthropics/claude-agent-sdk-demos, and the copies keep drifting apart.

One copy is enough under the demo's UI State and Components Specification, where the same UI state (persistent, structured application data) can power multiple different visualizations. Each React component is described by a `ComponentTemplate`, whose `stateId` names the state it uses, so several templates can point at one state:

```typescript
const weekView: ComponentTemplate = {
  id: "week_view",
  name: "Week calendar",
  stateId: "meeting_calendar"
};

const upcoming: ComponentTemplate = {
  id: "upcoming",
  name: "Upcoming events",
  stateId: "meeting_calendar"
};
```

The specification's calendar example follows this pattern, pairing the `meeting_calendar` state with week, list and timeline components.